**Q: Is chat retention just a number of days in the Compliance API's effective settings? I was going to cast it to an int.**

It's a nested object, so the cast would fail. The row is named `data_retention_periods` and has the type `data_retention`. A fixed 90-day window for chats looks like this:

```json
{
  "name": "data_retention_periods",
  "type": "data_retention",
  "value": {
    "chat": {
      "type": "fixed",
      "timescale": "day",
      "duration": 90
    }
  }
}
```

The number sits in `duration` and its unit in `timescale`, both under the `chat` key. Content redaction is simpler: `content_redaction_enabled` is a `boolean` row whose `value` is `true` or `false`. Rows vary by organization, so confirm that each one is present before reading it.